**Runbook: a slow simulation job driven by async tools**

Scope: a service that asks Claude, through the Messages API, to start engineering simulations as async tools and to report on them in JSON. An async call can keep running after Claude's turn ends. A *running result* marks a call as still in progress, a *late result* is one delivered later in the conversation, and the *wait tool* lets Claude wait for a call.

**1. Send requests directly.** The service calls the Messages API from its own loop, because the SDK tool runner isn't available with async tools. Don't route these jobs through batch processing either: a batched request that has the wait tool or `status` finishes with an `errored` result.

**2. Watch the clock after a wait call.** The prompt cache is lost if the wait outlasts its lifetime. Before it expires, take the request that Claude answered with the wait call and send it again with this setting:

```
max_tokens: 0
```

Certain requests can't use `max_tokens: 0`, so confirm against the cache pre-warming rules that yours qualifies.

**3. Append the simulation output.** A late result belongs at the end of `messages`, which usually leaves cached content untouched. Expect a possible cache miss if the preceding response was empty or if the service left a response out. In either case the late result can invalidate the cache from the previous result on.

**4. Check before publishing.** Structured outputs work with async tools, yet well-formed JSON doesn't prove that the simulation is over, since Claude can end its turn with a call still running. Either read a schema field that says whether the work has finished, or look at the service's own list of running calls, and publish only when nothing is pending.